**Four mistakes to avoid when setting up grading for a Claude API app**

An eval runs an app on example inputs and grades each output. These errors show up while planning that grading step.

**1. Letting price pick the grader.** Programmatic checks such as exact match or contains-substring are deterministic and free, which makes them tempting. A team that wants to know whether apology emails sound sincere might test for the word "sorry". Sincerity needs judgment, and the substring test measures something else. Low cost is no reason to use a grader that misses the property.

**2. Reporting one pass-rate for a classifier.** A dataset should include labeled positive and negative cases. Once it does, folding them into a single rate throws away the distinction that the labels provide. For a classification task the confusion matrix, which counts correct and incorrect calls on each class, is the natural family of metrics.

**3. Assuming the grade is all that can be logged.** The runner can also record side-channel metrics on every case, apart from output quality. Two of them are whether the model refused and whether it hit `max_tokens`. If either matters to the product, ask for it to be recorded on its own.

**4. Treating the cost decision as permanent.** In an eval built with `/claude-api build-eval`, the picked side-channel metrics go into `perf_fields`, and some teams add cost only out of fear of losing it. The selection controls what is displayed and nothing more. The runner stores `model` and `usage` whether or not cost was picked, so `cost_usd` can be added later.